**Code review: a team setup script for Claude Code 2.1.292 or later**

The submitted script, with placeholders in angle brackets:

```
export MCP_PROTOCOL_NEGOTIATION=legacy
claude plugin marketplace add <source>
claude plugin install <plugin>
```

The author's description adds: "Legacy is there because one stdio server connected slowly. We also want `FOO=bar python3 app.py` to run without prompts in the sandbox."

**Line 1.** Please reconsider this. Claude Code 2.1.292 (October 6, 2026) made protocol version 2026-07-28 the default negotiation for local (stdio) MCP servers on every install, including Bedrock, Vertex and Foundry, and `legacy` opts out of it. The slow connect has its own remedy in that release. When a stdio server ignores the newer protocol check, Claude Code remembers it for 7 days after one slow connect and uses the older connection method with no wait. Keep the line only if the team wants to opt out.

**Lines 2 and 3.** These can be merged:

```
claude plugin install <plugin> --marketplace <source>
```

Version 2.1.292 introduced `--marketplace <source>`, which adds the marketplace when needed and installs from it. It is not a way around policy, since the checks are the same ones that `claude plugin marketplace add` applies.

**The sandbox request.** Nothing in the script addresses it. The auto-allow improvement in 2.1.292 lets an interpreter command with an environment variable prefix run unprompted when strict sandbox mode is set in user, managed or `--settings` settings. Confirm that strict mode is set in one of those three places.